`anthropic.ToolSearchToolBm25_20251119TypeToolSearchToolBm25_20251119` is the value that the `Type` field of `ToolSearchToolBm25_20251119Param` requires in the Anthropic Go SDK. Its regex counterpart, `anthropic.ToolSearchToolRegex20251119TypeToolSearchToolRegex20251119`, goes on `ToolSearchToolRegex20251119Param`. These two structs are the SDK's tool-search params, and neither should be left as an empty literal, since `Type` is a string enum on both. The BM25 names have an underscore before the date, and the regex names have none.

```go
bm25 := anthropic.ToolSearchToolBm25_20251119Param{
    Type: anthropic.ToolSearchToolBm25_20251119TypeToolSearchToolBm25_20251119,
}
```